Turning a short brief into a complete LinkedIn campaign plan is a task that the plugin LinkedIn Ads Skills by PaidSync.ai, found in the Claude marketplace, assigns to a single skill. That plan sets out a campaign group and objective, and it defines targeting by industry, company, seniority, function and job title, with exclusions and audience size. The listing names this planning skill `linkedin-campaign-build`.